**Q: I'm writing my first system prompt and would love a real example to study. Can I read the one Claude Opus 5.6 runs with on claude.ai?**

You can. A system prompt is the set of instructions given to a model to frame a conversation, and the one Claude Opus 5.6 uses on claude.ai and the Claude apps is published in the Claude Platform release notes:

https://platform.claude.com/docs/en/release-notes/system-prompts/claude-opus-5-6

Keep its scope in mind as you read: it is the prompt for Claude Opus 5.6 on claude.ai and in the Claude apps. For advice on prompting the model in your own project, the Claude Opus 5.6 prompting guide is at https://platform.claude.com/docs/en/build-with-claude/prompt-engineering/prompting-claude-opus-5-6.